**`enabled` on the `bash`, `edit` and `glob` blocks**

`enabled` is an optional Boolean in each of the `bash`, `edit` and `glob` blocks under `tools.agent_toolset_20260401.configs`. These blocks are part of `anthropic_beta_bedrock_agent`, the Anthropic Terraform provider's resource for a Managed Agents agent on Amazon Bedrock. The attribute sets whether the tool is enabled and available to Claude. It overrides the setting in `default_config`, the default configuration applied to all tools in the set.

```terraform
tools = [{
  agent_toolset_20260401 = {
    configs = [{ bash = { enabled = true } }]
  }
}]
```